**Standard layout of a Claude Code plugin**

The standard Claude Code plugin layout, as described by Anthropic's `plugin-structure` skill, assigns each kind of content a fixed place under the plugin's root directory. `.claude-plugin/plugin.json` is the required manifest. `commands/` holds slash commands as .md files, and `agents/` holds subagent definitions as .md files. `skills/` has one subdirectory per skill, each with a required `SKILL.md`. `hooks/hooks.json` configures event handlers, `.mcp.json` defines MCP servers, and `scripts/` keeps helper scripts and utilities.

```
plugin-name/.claude-plugin/plugin.json
plugin-name/commands/
plugin-name/agents/
plugin-name/skills/skill-name/SKILL.md
plugin-name/hooks/hooks.json
plugin-name/.mcp.json
plugin-name/scripts/
```